# Code review: triaging plugin versions by `reach`

A Claude Enterprise administrator submitted this plain Python function. It takes a plugin version returned by the Plugins API, parsed into a dictionary, and decides whether a person should inspect the files.

```python
def needs_review(version):
    if not version["components"]:
        return False
    return version["reach"] in ("remote", "privileged")
```

For context, `reach` summarizes how far a version extends on members' machines and beyond. `remote` means it declares an MCP server, a CLI, or something that counts as one. `privileged` means it is not `remote` but meets a condition such as declaring a hook, or the server could not exclude one. `contained` means neither applies.

**Comment 1: remove the `components` shortcut.** The `components` list omits monitors, LSP servers, workflows, and app settings, while `reach` counts everything declared. An empty list is compatible with `privileged`, and even with `remote` when another declaration makes it so.

**Comment 2: `null` slips through as safe.** The last line returns `False` for `None`, the same as for `contained`. A `null` value means unclassified. It can appear on versions stored before components were recorded, and on versions whose reach could not be determined because a skill's `SKILL.md` or a command file was unreadable. Under today's rules, a version with such an unreadable file is never `contained`.

**Revised function:**

```python
def needs_review(version):
    return version["reach"] != "contained"
```

**Comment 3: old `contained` values are not final.** The server normally computes `reach` at the time a version is stored, using the rules then in force, so an older version's value can understate its reach. For older versions that matter to you, download the files with `GET /v1/organizations/plugins/{plugin_id}/versions/{version}/content` and read them.